**Q: `access_via` on scan-settings changes in Claude Security. Possible values?**

There are six. In the Claude Compliance API feed (GET `/v1/compliance/activities`), the `claude_security_scan_project_asset_updated` activity records a change to a repository's scan settings in a Claude Security scan project, and its `access_via` field, which describes how the actor was authorized, accepts these strings:

- "member"
- "organization_admin"
- "organization_capability"
- "organization_share"
- "owner"
- "unspecified"

The field is both optional and nullable, so code that reads these activities has to cope with a missing key and with a null value, in addition to the six strings. Note that "unspecified" is a real string value and is distinct from null.